The naming pattern `v<N>`, together with `baseline`, defines which variant directories the claude-api skill's eval report builder will read for a Claude app. The match has to be exact: `v1` and `v2` qualify, whereas `v1-better-prompt` and `variant_a` do not. Directories that don't match are ignored silently, with no warning. A descriptive name for the variant goes in the first line of `change.md`, the file explaining what changed.